**A hand-made permission in Azure gets in the way**

At a company that builds tutoring software, a helpful colleague opened the Azure portal and gave Anthropic's app read permission by clicking through the menus. The permission is visible in Azure, but linking the subscription still fails with “Couldn’t verify access”.

Claude Platform's Verification Portal gives two commands for linking a Microsoft Azure subscription. When verification fails and none of the portal's listed causes fits, check whether Anthropic's app received the Reader role in some other way, such as through the Azure portal. If it did, the fix has two steps, in this order:

1. Delete the Reader role assignment that was made the other way.
2. Have an owner of the subscription run the second of the Verification Portal's two commands again.

The tutoring team can click **Back to instructions** in the Verification Portal to see the commands again.